**`cleanupPeriodDays` (Claude Code setting)**

`cleanupPeriodDays` controls how many days Claude Code holds on to session transcripts and other application data before it deletes them. The value is a whole number of days, at least `1`, and the default is `30`. Any settings file accepts the key: user (`~/.claude/settings.json`), project (`.claude/settings.json`), local (`.claude/settings.local.json`) or the managed settings an organization deploys. By default, transcripts of sessions started or last continued in Claude Desktop or Cowork are kept past this period.

```json
{
  "cleanupPeriodDays": 20
}
```